**One request, two needs: the status code and the typed `Message`. How, in the C# SDK for Claude?**

Send the request through `WithRawResponse`, the Anthropic C# SDK's prefix for reaching the status code, headers and raw body. Then call `Deserialize()` on the result, which turns a non-streaming raw response into an instance of the C# class:

```csharp
using System;
using Anthropic;
using Anthropic.Models.Messages;

AnthropicClient client = new();

MessageCreateParams parameters = new()
{
    MaxTokens = 1024,
    Messages = [new UserMessageParam { Content = "Explain LINQ briefly" }],
    Model = Model.ClaudeOpus5_6,
};

var response = await client.WithRawResponse.Messages.Create(parameters);
var statusCode = response.StatusCode;
Message deserialized = await response.Deserialize();
Console.WriteLine(deserialized);
```

`Deserialize()` is awaited, and it is the method for non-streaming responses. A streaming raw response is read with `Enumerate()` instead.